`ANTHROPIC_FEDERATION_RULE_ID`, `ANTHROPIC_ORGANIZATION_ID` and one identity token variable together switch on the Anthropic SDK's direct path for Workload Identity Federation (WIF). With all three set, the SDK builds and performs the token exchange without constructor arguments. The rule ID has the form `fdrl_...`, and the organization ID is a UUID shown on the Organization page in the Claude Console. The token comes from either `ANTHROPIC_IDENTITY_TOKEN_FILE` or `ANTHROPIC_IDENTITY_TOKEN`. The SDK reads `ANTHROPIC_WORKSPACE_ID` too, though activation does not depend on it.

```bash
export ANTHROPIC_FEDERATION_RULE_ID="fdrl_..."
export ANTHROPIC_ORGANIZATION_ID="<organization UUID>"
export ANTHROPIC_IDENTITY_TOKEN_FILE="/var/run/secrets/anthropic.com/token"
```